Having lost a channel's instructions to an incomplete Terraform file once, a developer at a translation agency now audits every omitted field. One gap worries him: the configuration says nothing about the reply mode that a project manager picked for the client-requests channel.

This omission is harmless. A Claude Tag channel's reply mode, `reply_mode`, keeps its value when the Terraform configuration leaves it out, so the manager's choice survives the apply.

His caution is right for the other settings. The Anthropic provider clears `enabled`, `instructions`, `model`, `environment_id` and `guest_policy` whenever they're absent from `settings` on `anthropic_beta_claude_tag_slack_channel`. The channel then inherits the cleared setting, and the stored value can't be recovered. His audit can concentrate on those five and pass over `reply_mode`. The Claude Tag API behind the provider is in beta and available to Claude Enterprise organizations only.